**No unfinished item doesn't prove a clean break**

A client might conclude that a response stopped neatly between blocks because no partial block was reported. That inference can be wrong in the Resumable Messages beta on the Claude API. At `max_tokens` or the server timeout, a stop between blocks does produce an empty list, but so does a stop in the middle of a `redacted_thinking` block, for which no incomplete type exists. Both cases look the same in `incomplete_content`.